An admin giving Claude access to code in Claude Tag should first check where the repositories are hosted, because the credential differs by provider. A service-account token is what GitLab access calls for, rather than an app installation. An installed app is the route for GitHub, and the app to install is the Claude GitHub App, under which Claude authors its pull requests.